# Guide: what to do with a Claude directory listing once it is live

Publication in the Claude directory is not the end of a developer's control over a listing. The right next step depends on the goal and on the kind of submission, either a plugin bundle or an MCP connector. Both kinds are tracked in the developer portal at claude.ai/directory/manage.

**To ship changes to the software.** Either kind can be updated after it is published: the MCP server behind a connector, or the plugin itself.

**To track a plugin release.** Every new plugin version can be followed through three stages: the security scan, review, and publishing. While an earlier version is live, the status stays **Published** and the card under the plugin's name describes the newer version's progress. If the newer version doesn't pass, the live one is unaffected.

**To change a connector's listing.** Edit the listing and submit the edit. The current listing stays live until Anthropic approves the change, and the connector's card says whether the edit is in review.

**To learn what Anthropic said about a connector.** Read the reviewer feedback. When the status is **Changes requested** or **Not approved**, select **View feedback** on the card to read Anthropic's notes. The listing can then be fixed and resubmitted.

**To see how a connector is doing.** Check its metrics. A published connector has health and usage metrics.

**To take a listing down.** Delist it. This option exists after publishing for a server or a plugin. A plugin with the status **Delisted** isn't visible in the directory, and selecting **Relist plugin** asks for it back.